**Stopped a Managed Agents session, but my Python custom tool kept running**

*Our self-hosted worker uses the Python SDK with a blocking tool decorated with `@beta_tool`. I thought stopping the session cancels every tool call. Ours carried on. Why?*

Cancellation doesn't reach that kind of tool. In self-hosted Claude Managed Agents (beta), a stopped session normally has its in-flight tool calls canceled by the worker, but a Python SDK worker has no way to cancel a synchronous custom tool, meaning one defined with `@beta_tool`.

Instead, the worker gives such calls time to finish, waiting at most 150 seconds in total rather than per call. Any tool still unfinished at that point is left running, and the worker posts an error result for its call.